If your model gateway already accepts the value that your signing service produces, a self-hosted Claude Managed Agents server can skip OAuth token exchange. Leave out every `inference.credentials.exchange` setting, and the callback's result goes to the gateway as the credential. Add the group only when the signed assertion must first be swapped for a token at an OAuth token endpoint. In both arrangements the server needs the callback's address in `inference.credentials.assertion.url`, and the supplier that enables this flow is `oauth_exchange`, set in `inference.credentials.supplier` with the `gateway` provider.